By the seventh competitor, a camping-gear retailer's review-digest agent has crammed its context window with raw customer reviews and has little room left to write the comparison. The developer has been truncating pages to cope.

A multiagent session on Claude Managed Agents (beta) moves that reading out of the main agent. The coordinator delegates each competitor to a subagent, and each delegated piece runs in its own thread, an isolated conversation that begins with a fresh context window. The threads work in parallel inside the same container. When a subagent finishes, only its report comes back, so the coordinator holds seven short findings instead of seven piles of reviews.

The smallest setup adds a `multiagent` block whose roster is `[{"type": "self"}]`, letting the agent hand pieces to copies of itself, keeps workflows enabled, and uses the `system` prompt to assign one self-contained competitor per copy.